While unattended retry mode (`CLAUDE_CODE_RETRY_WATCHDOG`) is waiting for a usage limit to reset, an app built on the Claude Agent SDK for TypeScript receives two details about the limit, `rate_limit_type` and `resets_at`. Version 0.3.348 added them to the retry message type `SDKAPIRetryMessage`, grouped under a single field named `usage_limit`.